An agent in Claude Managed Agents (beta) can lose its listed subagents and its advisor model right after a type change. This happens when the request omitted them: a missing `subagents.predefined_agents` defaults to an empty list, and a missing `advisor` defaults to disabled. Both should be sent again in that request. Subsequent updates are more forgiving and retain what they leave out, but the one that moves from `coordinator` to `multiagent_20261001` is a full replacement of the `multiagent` block.